**Q: Where do the answers end up after the basic interactive setup command runs?**

In the basic interactive command template from the plugin-dev command-development skill, the Claude Code command writes the user's AskUserQuestion answers to `.claude/plugin-name.local.md`. Answers are stored as YAML frontmatter fields. Each choice from the multi-select features question gets its own field, which becomes true if the user selected it. A short Markdown summary follows the frontmatter. Q1, Q2 and Q3 below refer to the template's questions about deployment target, environments and features:

```yaml
---
deployment_target: [answer from Q1]
environments: [answer from Q2]
features:
  auto_scaling: [true if selected in Q3]
  monitoring: [true if selected in Q3]
  ci_cd: [true if selected in Q3]
  backups: [true if selected in Q3]
---

# Plugin Configuration

Generated: [timestamp]
Target: [deployment_target]
Environments: [environments]
```